A protein engineer at a small biotech has forty computer-designed miniproteins meant to stick to her target, and the only numbers beside them are a structure predictor's confidence scores. She has to decide which to keep. The binder-gauntlet skill in Anthropic's anthropics/life-sciences GitHub repository was written for this case. It is a validation and developability gauntlet for de novo designed protein binders and miniproteins, usable against any protein target. It applies when designs are scored only by structure-predictor confidence (ipSAE, ipTM, pAE), and it is used at two points: before designs are ranked, filtered or finalised, and at every selection round of a campaign to steer it. In Claude Code she installs it with:

```
/plugin marketplace add anthropics/life-sciences
/plugin install binder-gauntlet@life-sciences
```